Each night a sales-coaching product submits thousands of saved conversations to Claude Fable 5.1 for follow-up drafts. The pipeline trims old tool results first. No item ever fails, so the developer concludes that the trimming is harmless, though it invalidates earlier reasoning.

The silence is how the Message Batches API handles preserved thinking, the check that a `thinking` block's `signature` matches the conversation preceding it. While the field that takes `drop_block` or `error` is unset, a batch item never fails on this check. The API drops the failing blocks or, on some models, can let them through. It also sends no diagnosis header, the header that would name the cause.

A clean batch result therefore doesn't prove the history was untouched. If items with edited history should fail, set the field to `"error"` explicitly on the batch requests.